Amara's robotics club hosts its code on GitLab. She once asked Claude Code to review a teammate's change and leave its findings as comments there, and it told her the target was unsupported.

Claude Code 2.1.257 improved this. The command is:

```
/code-review --comment
```

The `--comment` option posts the review's findings. On a GitLab merge request, which is GitLab's name for a proposed change awaiting review, Claude Code now posts those findings through the `glab` command-line tool, using `glab mr note`, instead of reporting the target as unsupported. With version 2.1.257 or later, Amara can run the same command she tried before against her teammate's merge request, and the findings are posted on it.